**Decision guide: finding a tool in the TomTom Maps plugin**

TomTom Maps is a Claude marketplace plugin (claude.com/marketplace/plugins/tomtom-maps) that can be added to Claude and supplies TomTom maps, routing, geocoding and traffic data. Its marketplace page lists tools by name, so the names are the starting point for matching a task to a tool.

**When the task is finding places**, look at the seven search tools of the TomTom Maps MCP Server:

- For points of interest (POI), the names to check are `tomtom-poi-search` and `tomtom-poi-categories`.
- Where the search is tied to a location or a path, there are `tomtom-nearby`, `tomtom-area-search` and `tomtom-search-along-route`.
- The group is completed by `tomtom-fuzzy-search` and `tomtom-ev-search`, in which "ev" is the common short form of electric vehicle.

**When the task is about travel**, four tools cover routing and traffic. The name `tomtom-routing` is the general one, and `tomtom-ev-routing` is its counterpart with the "ev" label. Alongside them sit `tomtom-reachable-range` and, for traffic, `tomtom-traffic`.

**When the task calls for something visual**, the choice is between two tools. One is `tomtom-dynamic-map` and the other is `tomtom-data-viz`, whose suffix abbreviates data visualization.

A project involving electric vehicles will find relevant names in two groups, since `tomtom-ev-search` belongs with search and `tomtom-ev-routing` belongs with routing.